A logistics company runs dispatch-planning agents on its own self-hosted Managed Agents server. One morning the feature that reviews sessions for risky activity stops producing results, and the on-call engineer's first instinct is to bounce the container and hope it comes back.

The troubleshooting order for risk detection puts the log first: search the server log before you restart the server. Lines such as `call failed` or `the database has not applied` point to a specific fix.

On Docker Compose, this command shows the logs of the `migrate` and `cma-server` services:

```
docker compose logs migrate cma-server
```

On Kubernetes, this one collects the logs labeled with the server role in the `cma-server` namespace:

```
kubectl -n cma-server logs -l anthropic.com/role=server --tail=-1 --prefix
```

With the output searched, the engineer can decide what to change and restart afterward.